**Preserved thinking and the history-editing check on the Claude API**

A thinking block returned by certain Claude models is bound to the conversation that produced it. When an application sends that block back in a later request, the Claude API checks whether the context before it is still the same. This is the preserved thinking check, also called the history-editing check. If the system prompt, the tool list, or an earlier message has changed since the block was produced, the request can fail with a 400 carrying this message:

```
messages.N.content.M: Invalid `signature` in `thinking` block. The block is bound to a different conversation. Remove the block, or set `thinking.block_binding.prefix_mismatch_behavior` to "drop_block".
```

Up to two further sentences may follow. One names the beta header and appears when the request did not include that header. The other is optional and identifies the first message that changed.

How firmly the check is enforced depends on the model. Claude Fable 5.2, Claude Mythos 5.2, Claude Opus 5.6 and Claude Sonnet 5.6 enforce it for every account, and so does Claude Mythos 5.1 on the Claude API, Vertex and Foundry.

A second group is conditional: Claude Fable 5.1, Claude Opus 5.5, and Claude Mythos 5.1 on platforms other than those three. For these models a failing request always receives the 400 when `thinking.block_binding.prefix_mismatch_behavior` is `"error"`. When the field is unset, the 400 is possible but not guaranteed.

This failure does not go away with time. Sending an identical body a second time never clears it, because the mismatch is in the request itself. The `count_tokens` endpoint can return the same 400, so an application that counts tokens before sending may meet the error at that earlier step.